**Q: So for the scheduled reviewer to remember its last run, I save the session ID somewhere and pass it back next time? And can I check that the link held?**

Yes on both counts. The "Build a Scheduled Repository Reviewer" recipe for the Claude Agent SDK, in anthropics/claude-cookbooks, captures `session_id` from `ResultMessage`, persists it between invocations, and passes `resume` on the next run. To prove the continuity, the follow-up run sets an `output_format` schema that requires the reply to echo the previous review's id and its finding ids. The resume link thereby becomes a schema-validated field in the reply, which your code can assert on.